**How to fetch a dream from the Claude API with curl**

This procedure retrieves a single dream from the Claude API's Dreams API. A dream is an asynchronous job that reads a memory store and past sessions and writes a reorganized version of the store. The Dreams API is in research preview, so its request and response shapes may change without the deprecation period given to stable endpoints.

1. Find the ID of the dream. It is a string of the form `drm_...`. Store it in the shell variable `DREAM_ID`.
2. Put your API key in `ANTHROPIC_API_KEY`.
3. Send a GET request to `/v1/dreams/{dream_id}`, with the ID filling the `dream_id` path parameter:

```bash
curl https://api.anthropic.com/v1/dreams/$DREAM_ID \
    -H 'anthropic-version: 2026-10-21' \
    -H 'anthropic-beta: dreaming-2026-04-21' \
    -H "Authorization: Bearer $ANTHROPIC_API_KEY"
```

4. Read the returned `BetaDream` object for the job's status, its output memory store and its token usage. To poll a dream, run the same command again.

The Get a Dream endpoint lists three optional headers: `anthropic-version`, `anthropic-beta` and `anthropic-workspace-id`. The command above sends the first two, with the version `2026-10-21` and the beta value `dreaming-2026-04-21`. It leaves out `anthropic-workspace-id`. The API key travels as a bearer token in the `Authorization` header, and the dream's ID sits in the URL path.